**Some rows in our Claude usage report say `"us"` for inference geo even though our code never sets one, and others say `"not_available"`. Where do these come from?**

In the Claude API's legacy Messages usage report (`GET /v1/organizations/usage_report/messages`), `inference_geo` is `"global"`, `"us"` or `"not_available"`. It matches the request's `inference_geo` parameter when the request set one. Otherwise it falls back to the workspace's `default_inference_geo`, which explains your `"us"` rows. Models that do not support specifying `inference_geo` are reported as `"not_available"`, and that is also the value to pass in the `inference_geos[]` filter to select their usage. The field is always `null` unless you group by `inference_geo`. For new integrations, use `GET /v1/organizations/analytics/usage`.